**Why some bootstrap-delivered settings wait for approval in Claude Desktop on 3P**

*Our bootstrap server returns the AWS profile name and the Vertex project ID, but they don't apply until users approve them. Is something broken?*

No, those keys are consent-required. In Claude Desktop on 3P, consent-required keys include `inferenceBedrockSsoRoleName`, `inferenceBedrockProfile`, `inferenceBedrockAwsDir`, `inferenceBedrockAwsCliPath`, `inferenceAnthropicAwsWorkspaceId` and `inferenceVertexProjectId`.

For these keys, a value that a bootstrap server delivers takes effect only after the user approves it. The exception is a server whose address was set by machine-scoped device management. The `trustBootstrapDelivery` key overrides this default behavior. Approval is not needed at all for a value set in an MDM profile, the local configuration file or the Enterprise Admin Console.